**`skill-snapshot/` and `old_skill/` in Agent Skills evals**

`skill-snapshot/` is a copy of an existing Agent Skill taken before it is edited, so that the previous version can act as the baseline, the comparison point in an eval (structured evaluation). Create it in the eval workspace directory:

```
cp -r <skill-path> <workspace>/skill-snapshot/
```

Point the baseline run at this snapshot. Its results are saved to `old_skill/outputs/`, which takes the place of the `without_skill/` directory used when the baseline is no skill at all.